When an agent flagged by risk detection in Claude Managed Agents should be stopped before anything is changed, the administrator starts on the page that lists its findings. There, **Pause agent** followed by a confirmation halts the agent, and it ends the sandboxes of all its sessions, which a later resume won't recover. The fix and the updates to existing sessions happen during the pause. Ending it takes a click on **Resume** and a confirmation with **Resume agent**.